**Getting a task back from an MCP tool call**

A tool call can return a task description with status `working` in place of final content. SEP-2322 (created 2026-02-03), the Model Context Protocol proposal on Multi Round-Trip Requests, shows this reply for its echo tool:

```json
{
  "id": 1,
  "jsonrpc": "2.0",
  "result": {
    "task": {
      "taskId": "echo_dc792e24-01b5-4c0a-abcb-0559848ca3c5",
      "status": "working",
      "statusMessage": "Task has been created for echo tool invocation.",
      "createdAt": "2026-01-27T03:32:48.3148180Z",
      "lastUpdatedAt": "2026-01-27T03:32:48.3148180Z",
      "ttl": 60000,
      "pollInterval": 100
    }
  }
}
```

The client obtained it by sending `tools/call` with `"params": {"name": "echo", "task": {"ttl": 60000}}`, where the `task` object is what requests a Task. Later protocol revisions are absent from this finalized SEP and belong to the current specification.